**Programmatic access, step by step**

Programmatic access hands the credential work of an MCP tunnel (research preview on Claude Platform) to the tunnel stack running in your network. The stack:

1. Mints short-lived API tokens from your identity provider.
2. Fetches the tunnel token through the Tunnels API.
3. Generates the CA and the server certificate locally.
4. Registers the CA's public certificate, and nothing more, with Anthropic.

The private key never leaves your environment. Two duties are not automated away: you secure the private keys, and you renew the server certificate before it expires.